Anthropic's clinical-trial-protocol skill, published in the anthropics/life-sciences repository, lists the key elements of informed consent under 21 CFR 50.25. They are research purpose, duration, procedures, experimental nature, risks and discomforts, benefits, alternatives, confidentiality, compensation (if applicable), voluntary participation, withdrawal rights and contact information. For compliance, the skill cites 21 CFR Part 50, ICH-GCP E6(R2), institutional review board (IRB) requirements and, for US studies, HIPAA Authorization.